For exploring partner data and ecosystem insights from inside Claude, the Claude marketplace on claude.com offers a plugin that links a Claude workspace to an outside service. The stated aim of that link is to bring what the listing calls Ecosystem Intelligence into AI workflows. The service and the plugin are both named Crossbeam.